The local and remote session endpoint families of the Compliance API, for sessions on users' machines and sessions in the cloud respectively, share two restrictions. First, both are read-only. Second, neither accepts an Admin API key, the kind shaped like `sk-ant-admin01-...`; a request authenticated with one gets 403 Forbidden. A Claude Enterprise organization calls either family with a Compliance Access Key that has the `read:compliance_user_data` scope.